Lower latency in a production Zoom RTMS deployment comes from handling each connection on a worker in the Zoom server's own region. A server URL containing `fra` would go to a worker in the Frankfurt, Germany region, and one containing `sin` to a worker in the Singapore region. This recommendation, which relies on the region codes embedded in RTMS server URLs, is made by the Zoom plugin's RTMS guide under Server URL Geo-Routing.